**SMART on FHIR: discovery and scopes**

Anthropic's Claude for Healthcare plugin, published in the GitHub repository anthropics/healthcare, contains a skill called fhir-developer. One of its reference files, smart-auth.md, describes SMART on FHIR as the standard authorization framework for FHIR APIs, built on OAuth 2.0. The plugin is experimental. It is meant for evaluation against test or sandbox systems and has not been validated for clinical use.

Discovery is how an app learns a server's authorization setup. Servers must publish their configuration at `GET /.well-known/smart-configuration`. The reference gives this sample response:

```json
{
  "authorization_endpoint": "https://auth.example.org/authorize",
  "token_endpoint": "https://auth.example.org/token",
  "token_endpoint_auth_methods_supported": ["client_secret_basic", "private_key_jwt"],
  "scopes_supported": ["openid", "fhirUser", "launch", "launch/patient",
                       "patient/*.rs", "user/*.cruds", "offline_access"],
  "capabilities": ["launch-ehr", "launch-standalone", "client-public",
                   "client-confidential-symmetric", "permission-v2", "sso-openid-connect"]
}
```

A scope is a string that names the access an app is granted. SMART v2, the current standard, writes one as `<context>/<resource>.<permissions>`. The context is `patient`, `user` or `system`. The resource is a type such as Patient or Observation, or the wildcard `*`. Permissions are single letters: c for create, r for read, u for update, d for delete and s for search. In the sample above, `patient/*.rs` and `user/*.cruds` follow this pattern.

Each context corresponds to a kind of application. Patient-facing apps use `patient/` scopes, which require a `patient` launch context. Provider-facing apps use `user/` scopes, which depend on the user's access permissions. Backend services use `system/` scopes, which depend on a pre-configured policy.